**Q: We're an AWS shop. Do I have to call the Claude API directly to use thinking, or is it offered through AWS too?**

It's offered through AWS as well. Thinking, where Claude reasons through a problem before it answers, has stable status on three AWS options: Amazon Bedrock, Amazon Bedrock (bedrock-runtime), and Claude Platform on AWS. Should you later use another cloud, it is stable there too. The full list of platforms is:

- Claude API
- Amazon Bedrock
- Amazon Bedrock (bedrock-runtime)
- Claude Platform on AWS
- Claude Models on Google Cloud (Anthropic managed)
- Claude Models on Google Cloud (Google managed)
- Microsoft Foundry